**What a progress-update `thinking` block means for a Claude Sonnet 5.5 renderer**

Progress-update `thinking` blocks carry the user-facing notes Claude Sonnet 5.5 writes between tool calls whenever a note runs past a sentence or two. Briefer remarks come back as `text`. With `thinking.display` at its default, these blocks have empty text, so a client drawing only `text` blocks may show little during a long agentic turn. Obtain the note summaries and render each `thinking` block that has text. Chat interfaces and other products where users follow the work in real time need this most.